**Q: Same tools, same meaning, but my serializer sometimes emits JSON keys in a different order. Does Claude's prompt cache care?**

Yes. The Claude API derives the cache key from the exact bytes of the rendered prompt up to each `cache_control` breakpoint (the marker that ends a cacheable prefix). Equivalent meaning doesn't count, because reordered keys are different bytes.

The rule is positional. A single byte difference at position N invalidates the cache for all breakpoints at positions >= N. A reordered JSON key triggers it, and so does a timestamp or a different tool in the list. Since the render order is `tools` -> `system` -> `messages`, a shuffled key inside a tool definition lands ahead of every breakpoint in your system prompt and messages, and invalidates them all.